**Checking a Plugin's versions from the command line**

One curl command with two headers is enough to print a Plugin's first page of versions in a terminal. Set `PLUGIN_ID` to the Plugin's `plugin_`-prefixed ID and `ANTHROPIC_API_KEY` to an accepted key, such as an Admin API key with the `read:plugins` scope, then run:

```bash
curl https://api.anthropic.com/v1/organizations/plugins/$PLUGIN_ID/versions -H 'anthropic-version: 2026-10-21' -H "Authorization: Bearer $ANTHROPIC_API_KEY"
```

This request goes to List Plugin Versions, an endpoint of Anthropic's Plugins API that is restricted to Claude Enterprise organizations.